**How to get a virtual camera sending video with the Zoom Meeting SDK for Windows**

These steps follow the Zoom plugin's "Send Raw Data (Virtual Camera & Microphone)" guide. A virtual camera is a class implementing `IZoomSDKVideoSource`, whose callbacks the SDK calls when it is ready for frames.

**1. Join with video on.** The guide says that when no video shows, the cause is `isVideoOff = true` in the join parameters. Set it to `false`:

```cpp
JoinParam4WithoutLogin& params = joinParam.param.withoutloginuserJoin;
params.isVideoOff = false;  // Video ON to use virtual camera
```

**2. Move the sending loop off the callback.** If frames are not going out, the guide blames blocking in a callback, and its fix is a separate thread:

```cpp
void onStartSend() override {
    std::thread([this]() { SendFrames(); }).detach();
}
```

**3. Convert each frame before sending it.** The guide turns an OpenCV BGR frame into YUV420 (I420) with one call to `cv::cvtColor`:

```cpp
cv::Mat yuv;
cv::cvtColor(bgrFrame, yuv, cv::COLOR_BGR2YUV_I420);
```

**4. Pace frames at the suggested rate.** Choppy video, according to the guide, is caused by wrong timing and is solved by matching the suggested FPS (frames per second). The SDK delivers its suggested resolution and frame rate in `onPropertyChange`, so store the values there:

```cpp
void onPropertyChange(IList<VideoSourceCapability>* caps, VideoSourceCapability suggest) override {
    target_width_ = suggest.width;
    target_height_ = suggest.height;
    target_fps_ = suggest.frame;
}
```